**Q: I've used plenty of REST APIs with page numbers or offsets. What's the equivalent when listing an organization's Claude API keys?**

The List API Keys endpoint, `GET /v1/organizations/api_keys`, paginates with cursors. A cursor here is the ID of an object that marks your position in the list, and two optional string query parameters accept one:

- `after_id` returns the page of results immediately after the object with that ID.
- `before_id` returns the page of results immediately before that object.

```bash
curl "https://api.anthropic.com/v1/organizations/api_keys?after_id=apikey_01BcDeFgHjKmNpQrStUvWxYz" \
    -H 'anthropic-version: 2026-10-21' \
    -H "Authorization: Bearer $ANTHROPIC_API_KEY"
```

The response supplies suitable cursors: `last_id` can serve as the next `after_id`, and `first_id` can serve as `before_id`.